A token count for a message has its own endpoint, POST `/v1/messages/count_tokens`, and its own result type, `MessageTokensCount`. In the Anthropic Python SDK, a program reaches that endpoint through the SDK client's `messages` resource and passes the parameters as keyword arguments. The call to make is `client.messages.count_tokens`.

```python
# POST /v1/messages/count_tokens
tokens = client.messages.count_tokens(**params)
```